**`strictKnownMarketplaces` sent by Claude Desktop**

`strictKnownMarketplaces` is Claude Code's plugin marketplace allowlist, and Claude Desktop can supply it as a parent setting, meaning a setting passed when the app starts Claude Code. Claude Desktop 2.16120.0 or later sends the allowlist when its managed configuration turns off user-added plugin marketplaces. Claude Code v2.1.282 or later honors that list, provided the winning managed source doesn't set its own `strictKnownMarketplaces`.